# Review comments on a draft internal announcement

The draft announces Claude Desktop on 3P (third-party inference) connected to Claude Models on Google Cloud (Anthropic managed). Each quoted line needs a correction.

> "Google runs this service for us."

Google Cloud bills for it, but the service is the Claude API and Anthropic operates it. Because we subscribe, we can connect Claude Desktop on 3P to one of our Claude workspaces.

> "Conversations go to Google."

They are sent to Anthropic, and Anthropic's Commercial Terms of Service apply to them. Please say so explicitly.

> "Turning on HIPAA readiness brings the app under Anthropic's BAA."

It doesn't. Anthropic's business associate agreement excludes Claude Desktop on this provider, and also on Claude Platform on AWS, even with HIPAA readiness enabled. Replace the line with an instruction to keep protected health information (PHI) out of sessions on these providers.

> "Workspace admins can pick an inference region."

Nobody can change that setting here. Each workspace has `global` as its default inference geography, and the value is read-only. Selecting a region for inference calls for Google Cloud's Agent Platform instead.

> "Any version of Claude Desktop will work."

State the minimums: 19.9903.0 or later on each device, or 19.28495.1 or later for in-app Google sign-in, with all devices updated before that method is deployed. A Google Cloud project that's set up for the service is also required.